**Drawing a null-safe context bar in Python for Claude Code**

A Python script for Claude Code's status line must cope with a context usage value that may be null. Chained `.get()` calls with defaults plus `or 0` produce a number, and `int()` makes it whole. Floor division, `pct * 10 // 100`, gives the count of filled blocks, and empty blocks pad the bar to ten characters. The model name is at `data['model']['display_name']`. All of this operates on `data`, which comes from `json.load(sys.stdin)`.

```python
data = json.load(sys.stdin)
pct = int(data.get('context_window', {}).get('used_percentage', 0) or 0)
filled = pct * 10 // 100
bar = '▓' * filled + '░' * (10 - filled)
```